# Design note: linking Claude API spans to application traces in C#, with and without the SDK

An OpenTelemetry trace is a tree of spans, each one a timed operation. A C# application that calls the Claude API can attach the API's spans to its own tree in two ways, depending on how it sends requests.

## Through the Anthropic C# SDK

Make the SDK call while one of your spans is active. The nesting then runs from your span, to the SDK span inside it, to the API span inside that. In .NET, your span comes from an `ActivitySource`:

```csharp
var source = new ActivitySource("MyService");

using (source.StartActivity("summarize_issues"))
{
    await client.Beta.Sessions.Events.Send(session.ID, parameters);
}
```

Here `client` is an `AnthropicClient`, the method belongs to the beta sessions API, `session` is an existing session and `parameters` holds a `user.message` event. The `using` block bounds the `summarize_issues` span, so the `await` belongs inside the braces.

## Through raw HTTP or another client

When the Anthropic SDK is not making the request, the application injects trace context, the data that identifies the active span, into the request's headers:

```csharp
new TraceContextPropagator().Inject(
    new PropagationContext(Activity.Current?.Context ?? default, Baggage.Current),
    request,
    (carrier, key, value) => carrier.Headers.Add(key, value));
```

The first argument pairs the current activity's context, or `default` if no activity exists, with `Baggage.Current`. The second is the outgoing request. The third tells the propagator how to add each header to it.

## Which path applies

Code that uses `AnthropicClient` takes the first path and wraps its calls. Code that builds its own requests to the Claude API takes the second and performs the injection before sending.